Working with subaccounts' call recordings in Zoom Phone means fetching a user's recordings, getting call recordings, finding a recording by call ID, and downloading either a phone recording or its transcript. The Zoom plugin for Claude, at `partner-built/zoom-plugin` in anthropics/knowledge-work-plugins, lists the five matching APIs in its classic OAuth scopes reference under the scope for viewing and managing subaccounts' call recording information, `phone_recording:master`.